The night before a client meeting, a senior associate has to proofread the slide that shows which parts of an industry are in and which are out. He wants a short list of what to test.

The pitch-deck skill in Anthropic's Pitch Agent plugin (anthropics/financial-services) supplies three verification questions for a market definition slide in its Content Mapping Reference. The first asks whether every segment has the appropriate symbol: ✓ for an included segment and × for an excluded one. The second asks whether key players are correctly assigned to their segments. The third asks whether the definition matches the source methodology, since the definition text should align with how the sources define the market. He can check the marks, the company placements and the wording in that order.